**Q: In the terminal, Claude Code gives me Approve and Deny choices for held messages from other sessions. Where's that dialog in the Desktop app?**

It isn't there. The Desktop app can't show Claude Code's approval dialog for a held cross-session message, meaning text from another of your sessions that the inbound default didn't deliver immediately. The message waits until the `dialogExpiry` deadline, five minutes by default, the same way it does in non-interactive sessions such as `claude -p`. In those sessions, Claude Code delivers the message if a mode or settings change allows it before the deadline. Past the deadline, it drops the message and reports it as expired to a sender it can reach.